Developers building a support ticket classifier with Claude may want additional sample code, along with in-depth advice on how to evaluate the results. Both are collected in one place on Claude Platform. That resource is the classification recipe in Anthropic's cookbook, and it can be found at https://platform.claude.com/cookbook/capabilities-classification-guide.